Dana runs sales operations at a software company, and her reps lose hours switching between tools to research accounts, find new prospects and write first emails. She wants Claude to help with those jobs using the signal data her team already keeps in Common Room.

The Common Room plugin does this. It is a partner-built plugin in Anthropic's knowledge-work-plugins GitHub repository, in the folder `partner-built/common-room`. It connects Claude to Common Room's MCP server and gives Claude ten skills for go-to-market (GTM) workflows. These cover account research, contact research, call prep and follow-up, personalized outreach, prospecting, account and champion watchlists, contact actions, manager reporting, ROI attribution and weekly briefings. According to the plugin's README, every output is grounded in Common Room signal data: 1st-party product signals, 2nd-party community signals, 3rd-party intent signals, and research from RoomieAI and Spark.